Accepting a host's unmute request automatically in the Zoom Windows Meeting SDK happens inside `onHostRequestStartAudio(IRequestStartAudioHandler* handler)`, guarded by a null check:

```cpp
if (handler) {
    handler->Accept();
}
```

The Zoom plugin's Mute Bot example in anthropics/knowledge-work-plugins pairs this override with three others: `onUserAudioStatusChange`, `onUserActiveAudioChange` and `onMuteOnEntryStatusChange`. Its file uses the namespace `ZOOM_SDK_NAMESPACE` and includes `<windows.h>`, `<cstdint>`, `<meeting_service_components/meeting_audio_interface.h>` and `<iostream>`. All four overrides belong to a class derived from `IMeetingAudioCtrlEvent`, named `MuteBotAudioListener`.